Two dated strings appear in a ski-rental company's hand-written HTTP wrapper for its Claude agent, and a developer cleaning up the file assumes that one duplicates the other. She is about to delete one. Both should stay, because Claude Managed Agents requests sent over raw HTTP carry two separate headers with different dates.

The version header is `anthropic-version: 2026-10-21`. The beta header is `anthropic-beta: managed-agents-2026-04-01`, and it names the Managed Agents beta. They travel together on calls to `/v1/environments`, `/v1/agents` and `/v1/sessions`. In bash, one array keeps them beside the content type and the API key:

```bash
HEADERS=(
  -H "Content-Type: application/json"
  -H "x-api-key: $ANTHROPIC_API_KEY"
  -H "anthropic-version: 2026-10-21"
  -H "anthropic-beta: managed-agents-2026-04-01"
)
```

A cURL command then expands the array with `"${HEADERS[@]}"`, so every request sends both dated values.